**New to Claude Code here. Which settings file should hold my sandbox's allowed domains, and is there a case where mine get ignored?**

The `sandbox.network.allowedDomains` key, which pre-allows hosts for sandboxed commands, can go in any of the four settings files: user (`~/.claude/settings.json`), project (`.claude/settings.json`), local (`.claude/settings.local.json`), or the managed settings your organization deploys. Project and local settings are subject to limits for this key, so entries there don't always apply.

One case overrides all of this. When your organization sets `sandbox.network.allowManagedDomainsOnly` in managed settings, only the managed `allowedDomains` list counts, and domains you add in your user, project, or local file don't join the allowlist.